A permission check on a git command that changes nothing can be surprising, but it follows from version 0.3.325 of the Claude Agent SDK for TypeScript. Three kinds of repository fell outside the change: the one belonging to the working directory, one belonging to an additional directory, and a trusted one. In any other repository, the release replaced auto-approval with the permission flow for read-only git commands.